A curriculum director in a state other than Texas has seen "modified" science lessons that quietly drop the hardest part of the standard. He wants to know whether Claude for Teachers is instructed to avoid that. Rule R2 (Three-dimensional scope preservation), in the science reference of the `k12-lesson-differentiation` skill, addresses it.

Every tier must address the original Performance Expectation (PE), and every SEP, CCC and DCI element must appear in all tiers, "including the hard cases." For states other than Texas, all three NGSS dimensions are non-negotiable. For the SEP, the same foregrounded practice or practices appear in every tier's task: if the lesson foregrounds "Constructing Explanations," every tier constructs an explanation. For the CCC, the same crosscutting concept lens is applied in every tier. For the DCI, the same disciplinary core idea is the content target for all tiers.